**Q: My Python batch script uses `client.messages.batches.create`. What has to change to get Claude's extended output?**

Extended output, which lifts a Message Batches API request's `max_tokens` cap from 128,000 to 300,000, is in beta, so move to the SDK's beta namespace. Import both types from `anthropic.types.beta`, call `client.beta.messages.batches.create`, and pass the header through `betas`:

```python
import anthropic
from anthropic.types.beta.message_create_params import MessageCreateParamsNonStreaming
from anthropic.types.beta.messages.batch_create_params import Request

client = anthropic.Anthropic()

message_batch = client.beta.messages.batches.create(
    betas=["output-300k-2026-03-24"],
    requests=[
        Request(
            custom_id="database-handbook",
            params=MessageCreateParamsNonStreaming(
                model="claude-opus-5-5",
                max_tokens=300_000,
                messages=[
                    {
                        "role": "user",
                        "content": "Write a book-length handbook on relational database design.",
                    }
                ],
            ),
        ),
    ],
)
print(message_batch)
```

Each `Request` wraps a `MessageCreateParamsNonStreaming`. The model matters too: Claude Opus 5.5 works here, while Claude Opus 5.6 and Claude Sonnet 5.6 fail above 128,000 output tokens even with the header.